**Q: I've written a few MCP servers and I'm adding URL mode elicitation. I authenticate the user when the flow starts. Is one check sufficient, and what else falls on the server?**

One check isn't enough. Model Context Protocol proposal SEP-1036 (created 2025-07-22, status Final) requires servers to verify user identity at both the beginning and the end of a URL elicitation flow, which is the interaction the user carries out at a URL in the browser. Two other server requirements sit alongside it: elicitation state must be bound to authenticated user sessions, and the server must implement appropriate rate limiting. SEP-1036 is preserved as the record of the accepted design, and authoritative requirements are in the current MCP specification and its changelog.